An AWS access key ID, secret access key and session token take the place of a bearer API key when a developer creates a user profile with curl on Claude Platform on AWS. The key pair is joined by a colon, the token travels in a header, and Anthropic's example adds a workspace ID header. The scheme that signs this beta `POST /v1/user_profiles` request is AWS SigV4, set up with these curl options:

```bash
--aws-sigv4 "aws:amz:$AWS_REGION:aws-external-anthropic" \
--user "$AWS_ACCESS_KEY_ID:$AWS_SECRET_ACCESS_KEY" \
-H "x-amz-security-token: $AWS_SESSION_TOKEN" \
-H "anthropic-workspace-id: $ANTHROPIC_AWS_WORKSPACE_ID"
```